**Tool use where the application writes only a loop**

A PHP service can let Claude call its tools without writing any code that detects tool requests or sends results back. Detecting the request, executing the tool, delivering the result and producing Claude's following message all happen automatically on each iteration. The component responsible is the tool runner, a beta SDK feature created in PHP by `$client->beta->messages->toolRunner(...)`. Since it iterates over Claude's messages, `foreach` is enough to drive it:

```php
foreach ($runner as $message) {
    foreach ($message->content as $block) {
        if ($block->type === 'text') {
            echo $block->text, "\n";
        }
    }
}
```